Scheduled deployments and rate limit lookups are where the Anthropic Terraform provider's support for two cloud platforms diverges. A team on Claude Models on Google Cloud (Anthropic managed) can use them, on top of everything that is supported on Claude Platform on AWS. A team on Claude Platform on AWS won't find them listed as usable. The types in question are the beta resource `anthropic_beta_deployment` and two data sources, `anthropic_workspace_rate_limits` and `anthropic_rate_limits`.